**The life of a report pack, run by run**

This timeline follows the instructions that the `report-pack` skill, part of Anthropic's Small Business plugin, gives Claude as an owner's report goes from first request to standing delivery. A "pack" is the owner's custom recurring report, and its "cadence" is the schedule on which it arrives.

**First request.** Claude starts by looking for a saved report definition, held by the `report-builder` skill. No definition exists yet, so the spec is built and the owner confirms it once.

**After a useful run.** This is the single moment for offering a cadence, in plain words such as "Want this every Monday morning?" On a yes, the cadence is saved with the definition. On a no, or on silence, the offer is dropped. In either case the skill tells Claude never to make the offer a second time.

**Any later run.** The check for a saved definition comes first again, as it does on every run. Since the pack is now saved, Claude does not re-interview the owner about it.

**A scheduled Monday.** The skill bars Claude from asking the owner anything. Its reasoning is that a scheduled report is one that arrives without the owner in the loop.

**A scheduled Monday when a connector fails.** A connector is a link to one of the owner's data tools, and a failed one is not grounds for skipping the run. Claude is told to ship the pack with the gap named: `report-builder` marks the affected metric "n/a" and identifies the source that was down.